**When an MCP server needs more than tools**

A developer designing a Model Context Protocol (MCP) server can test the integration against one phrase: "Claude calls a function." An integration that matches that description is served by tools, and tools are all that most servers require. One that doesn't match is a candidate for the other two primitives, resources (controlled by the host application) and prompts (controlled by the user). The advice comes from the `resources-and-prompts.md` reference in the `build-mcp-server` skill of the `mcp-server-dev` plugin, published in anthropics/claude-plugins-official.